**Our logs all land in one place now, but they're messy. What should we clean up so an AI agent can analyze them?**

Michael Moore, Anthropic's Cybersecurity Lead, lists several fixes in "Seven security projects for defenders to start now" (December 2026). When possible, normalize events to a common schema such as OCSF. Synchronize clocks and record events in UTC. Use consistent identifiers for users, hosts, and workloads. Finally, document what each field means. His reason for that last item is that an agent, like a new analyst, may draw the wrong conclusion from an undocumented field.